Whenever a staffing agency opens a new regional desk, an HR event triggers a small function that gives that desk's group access to the candidate-summary plugin. During a reorganization eight events fire in the same second, and three of the calls fail, although traffic is far below any rate limit.

Those calls are installation-setting writes in the Plugins API for Claude Enterprise organizations. An installation setting says who can use an organization-owned plugin:

```http
POST /v1/organizations/plugins/{plugin_id}/installation_settings/{target}
```

When several such writes for the same plugin arrive at the same time, some can be answered with `503` and `x-should-retry: true`. This is separate from the rate limits, so staying under 60 writes per minute does not prevent it.

The fix is to queue the events by plugin ID and send each plugin's writes one at a time. A write refused this way is safe to send again after a second or two.